**Surely token counting works on every Claude API surface?**

*My design doc has a Managed Agents app trimming its inputs based on a token count taken beforehand. I assumed anything the Messages API has, Managed Agents has too.*

That assumption fails for this feature. Token counting, which estimates the input tokens in a message before it goes to Claude, has the status Not available for Managed Agents, so an application built there can't use it. The design doc needs a different plan for that step.

The Messages API is where the status is Available. It covers all models on the Claude API, Amazon Bedrock, Claude Platform on AWS, Microsoft Foundry and both Google Cloud offerings (Anthropic managed and Google managed), and four models on Amazon Bedrock (bedrock-runtime).